A developer adjusts a multi-turn token estimate for the newer tokenizer in Claude Haiku 5.5 and still sees input counts come in above it. Retained thinking can account for the gap. Every earlier assistant turn's thinking blocks remain in context on Claude Haiku 5.5 as input tokens, whereas Claude Haiku 4.5 held on to the latest turn's only. To drop the older ones, the feature to use is thinking block clearing.